**Suggested Connectors**

Suggested Connectors is the feature that lets Claude recommend a connector in a chat when the connector is relevant to the user's task. Eligibility follows from being a directory connector, which is an MCP server listed in Anthropic's directory after review. Every directory entry is eligible automatically, and no separate opt-in exists. Custom connectors, the MCP servers that a user or organization Owner adds to Claude by URL, are never suggested.